**We deploy some services on Node, one on Bun, and a few edge functions. Can all of them share the Anthropic TypeScript SDK for Claude API calls?**

They probably can, provided that each runtime is on the supported list and meets its minimum version. For `@anthropic-ai/sdk`, the Anthropic TypeScript SDK, these are:

- Node.js: 20 LTS or later, limited to versions that have not reached end of life (non-EOL).
- Deno: v1.28.0 or higher.
- Bun: 1.0 or later.
- Nitro: v2.6 or greater.
- Cloudflare Workers.
- Vercel Edge Runtime.

Look closely at your Node services, since Node.js 18 is below the minimum and an end-of-life release doesn't count as supported. If one of your edge functions runs somewhere else, you can open or upvote an issue on the `anthropics/anthropic-sdk-typescript` GitHub repository.